Applying the unified HIPAA configuration to a Claude Enterprise organization is irreversible and reserved for one role, the Primary Owner. The setting serves organizations that handle protected health information under a BAA with Anthropic, and it includes Claude Code. While it is still pending, **Organization settings > Data and privacy** shows a row with a title ending in **HIPAA configuration** and an **Apply** button. A Primary Owner who finds that button grayed out can hover the pointer over it to learn why.